**Package installs in Claude Tag without a domain entry**

Installing a package from a common registry usually works in a Claude Tag channel before anyone allowlists a hostname, as long as the sessions run in an Anthropic-hosted environment. The reason lies in the compute configuration behind the channel's sessions, which has a network access setting separate from domain entries and connectors. That configuration is the channel's environment, and the starting level of its setting, the one covering common package registries, is named **Limited access**.